App creation, OAuth or a webhook, and a token stored in a vault are the setup that both Slack and email delivery require. For that reason the first version (v0) mocks the connector by default, and the real wiring is left for v1. A founder who prefers to connect right away can do so once Claude has pulled the latest connector docs. In either case, Claude answers a named destination by spelling out the MCP server, the vault credential, and whether the work is doable today or becomes Next direction #1. Anthropic's launch-your-agent skill for Claude Managed Agents gives these instructions.